The help desk at an architecture firm gets the same question every few days: someone opens an in-house plugin in Claude Code, reads the warning about trusting it, and asks whether it is okay to go ahead. Lena, who manages the desk, wants the answer to appear beside the warning.

Claude Code has a setting for this, `pluginTrustMessage`. It takes a string and adds the organization's own text to the plugin trust warning in the `/plugin` details pane. A typical use is confirming that plugins from an internal marketplace have been vetted. The key is managed-only, so it goes in the settings the organization deploys, such as `managed-settings.json`:

```json
{
  "pluginTrustMessage": "All plugins from our marketplace are approved by IT"
}
```

Lena's text is added to the warning. When the key is unset, which is the default, Claude Code shows the standard warning alone.